Should a platform that serves Claude on Amazon Bedrock register the Enterprise Frontier Safeguards (EFS) bucket and KMS key once for its whole AWS account? No, they belong on the Bedrock project of each end customer. Three inputs are needed: the key's ARN, the bucket's ARN, and the ID of whichever account owns the bucket. The AWS CLI command that saves them is `put-project-data-retention-storage`:

```bash
aws bedrock put-project-data-retention-storage \
  --project-identifier "$PROJECT_ID" \
  --model-provider anthropic \
  --storage-destination customer_managed \
  --storage-configuration "kmsKeyArn=arn:aws:kms:us-east-1:111122223333:key/1234abcd-12ab-34cd-56ef-1234567890ab,s3BucketArn=arn:aws:s3:::amzn-s3-demo-bucket,s3BucketOwner=111122223333" \
  --region us-east-1
```